**Q: Just checking my understanding of Zoom OAuth: I make up a random value, save it in the session, Zoom echoes it back, and I refuse the request if it's different. Right?**

That's right, and the value is the OAuth `state` parameter. The state-parameter page in the Zoom plugin for Claude (partner-built, in anthropics/knowledge-work-plugins) lays out this protection against Cross-Site Request Forgery (CSRF) in five steps:

1. The app generates a random state before redirecting to OAuth.
2. The app stores the state in the user's session.
3. Zoom includes the state in the callback.
4. The app verifies that the state matches the session value.
5. If the state doesn't match, the app rejects the request as detected CSRF.